**Day two of Access Transparency, empty feed, verifier exits 3. Did I botch the setup?**

Probably not, provided the responses behind that status are `404`s. Your organization's transparency log (beta) is created only when Anthropic records the first Access Transparency event after enablement. Before that event, every transparency log endpoint returns `404`, and `axt-verify`, Anthropic's open-source verifier, exits `3`, meaning the run could not complete. That is the expected state for a newly enabled organization.

It stops being expected in two cases. After any run has succeeded, escalate an exit status `3` that persists. Also escalate if the endpoints keep returning `404` more than a few days after the Activity Feed first shows an Access Transparency event.